Stream-first is the ordering pattern for Claude Managed Agents sessions: open the session's event stream, and only then send the user message. The reason is that the stream, which uses server-sent events (SSE), delivers only the events that occur after it opens. In the Go SDK's beta namespace, this means calling `client.Beta.Sessions.Events.StreamEvents` ahead of `client.Beta.Sessions.Events.Send`.